# Worked example: measuring the prompt cache share of a contextual ingestion run

Contextual embeddings ask Claude to write a short description situating each chunk within its document before the chunk is embedded. The Claude Cookbook guide on contextual retrieval (September 13, 2024) does this in Python with the Anthropic SDK and uses prompt caching so the full document is not processed at the uncached rate for every chunk.

The guide's run started like this:

```python
contextual_db = ContextualVectorDB("my_contextual_db")
contextual_db.load_data(transformed_dataset, parallel_threads=5)
```

More threads finish sooner. Fewer threads are the better choice if you are worried about your API rate limit.

While it works, `ContextualVectorDB` adds each response's `usage.input_tokens`, `usage.cache_read_input_tokens` and `usage.cache_creation_input_tokens` to running totals, then reports the cached share:

```python
total_tokens = (
    self.token_counts["input"]
    + self.token_counts["cache_read"]
    + self.token_counts["cache_creation"]
)
savings_percentage = (
    (self.token_counts["cache_read"] / total_tokens) * 100 if total_tokens > 0 else 0
)
```

For 737 chunks from 9 codebases, the totals were 1,223,730 uncached input tokens, 2,267,069 cache-read tokens and 176,079 cache-creation tokens. They sum to 3,666,878, and 2,267,069 divided by that sum, times 100, gives 61.83%. The conditional returns 0 if the total is zero.

That percentage counts tokens, not dollars. The guide separately estimated input cost at about $2.85 with caching against about $9.20 without, a 69% saving. Cache read prices differ by model, so those dollar figures describe that run only.

The share depends on chunks per document. Each full document is written to the cache once and then read for each of its chunks, so files with many chunks gain more. Keeping a document's chunks together, one document after another, is crucial; randomly shuffling chunks undermines cache efficiency.